Imagine a Claude API agent on Claude Fable 5.2 that used to trim old tool results and no longer does. Two observations show that the repair held. First, an eval run with `drop_block` (the API drops reasoning invalidated by a history edit) produces zero `prefix_binding_mismatch` entries on the test slice. Second, the score differs from the original harness's score by no more than noise. Entries from the separate model check, which decides whether the current model can read a `thinking` block, get their own tally. Meeting both conditions is the goal of Arm 3 in the preserved-thinking three-arm protocol.